Most customers of a call-transcription service are retailers and utilities, but a new prospect is a pharmacy chain whose calls include prescriptions and diagnoses. The developer reasons that the signed healthcare agreement with Anthropic covers it, and that the data belongs to the pharmacy anyway, so the calls can use the same workspace as everyone else.

That workspace uses Enterprise Frontier Safeguards (EFS), and both arguments fail. On Claude Platform, EFS is not a HIPAA-eligible service, and a Business Associate Agreement (BAA) with Anthropic doesn't cover it. Protected health information (PHI) must not be sent to a workspace that uses EFS.

Whose data it is makes no difference: the rule includes PHI that a company sends on behalf of its customers. The pharmacy's calls have to stay out of the EFS workspace, so the developer needs a plan to split traffic with PHI from the rest.